**Reading a successful `bash_code_execution_result`**

`bash_code_execution_result` describes a finished Bash command in the Claude API code execution tool. On success, `return_code` is 0 and `stdout` carries the output. The `content` list has one entry per file that the command left in `$OUTPUT_DIR`, the output directory given to each call, and every entry includes a `file_id` for the Files API. This command returned no files:

```json
{
  "type": "bash_code_execution_result",
  "stdout": "total 24",
  "stderr": "",
  "return_code": 0,
  "content": []
}
```